To track which contracts in a revenue workbook have been tested, an auditor might want a column marking each one ✓ (tested), IP (in progress) or NP (not yet started), plus a legend at the bottom. Describing that layout in conversation is enough for Claude in Excel to build it, and the same goes for other status indicators, legends and new calculations.